During a load test, a QA engineer fires several large uploads at once and sees some return 503 although the approval process is clearly alive. The setup is srt-proxy from Anthropic's Sandbox Runtime, where a separate process called the decider can ask to inspect a request body with `need_body`. The proxy holds at most 64 MiB of request bodies for the decider at once. Each body counts at its Content-Length, or, when there is none, at the `max` size the decider requested. A `need_body` that would push the total past 64 MiB is refused with 503 `decider_unavailable`; it is not queued. Two uploads without a Content-Length, each requested at a `max` of 32 MiB, fill the whole budget, so a third is refused while they are held.